Reviewing chat transcripts for a furniture shop, a product manager notices that an assistant keeps opening with a recap: the customer wants a desk, under $300, narrow enough for an alcove, with no glass top. The customer already knows all of that.

The `search-discovery` skill of the shopping agent in Anthropic's `anthropics/commerce-agents` repository handles such constraints differently. It tells the agent to take the budget, the recipient, dates, sizes, intended use and dealbreakers from two places, the customer's message and the profile the agent was given, and to apply them. The agent should then let the results show that it did so instead of reading the constraints back. For the desk request, the shortlist itself would contain narrow, glass-free desks within the budget, and the recap would be left out.